**Giving Claude Cowork direct access to your tools**

Some tasks go better when Claude Cowork can work directly with the systems involved, such as pulling a shift's pages from PagerDuty or reading incident channels in Slack. The user decides what permissions and access Cowork gets. The feature that links Cowork to those systems is called connectors, and the place to set one up is **Customize → Connectors** inside Cowork.